A letting agency plans to have an automated voice phone prospective tenants about viewings. Tomasz, the office manager, wants to know what those people hear first, and whether they will realise that they are not speaking to a member of staff.

The listing for the Zeeg plugin in the Claude marketplace answers this. It states: "Every voice agent call opens by telling the person that an AI is calling and that the call is recorded and transcribed." A voice agent is one of Zeeg's AI phone agents, which the plugin lets users review and tune from Claude.

According to the listing, then, a prospective tenant learns three things at the start: the caller is an AI, the call is recorded, and the call is transcribed. The listing says this of every Zeeg voice agent call.